Two mistakes are to be avoided when a trial participant can no longer be reached. One is labeling the person as withdrawn when no contact attempts have been documented. The other is replacing a lost-to-follow-up participant, which should happen only if the protocol itself provides for replacement. Both cautions come from the clinical-trial-protocol skill in Anthropic's anthropics/healthcare GitHub repository, where they apply to protocol subsection 7.3, "Lost to Follow-Up."